An admin for a sales email assistant picks the company's Amazon S3 bucket for Transcripts and Safety Cases and saves the workspace. The Claude Console answers only that workspace settings failed to update, with no failed checks to work from. He considers redeploying the AWS resources just in case.

A smaller step comes first. In customer-owned storage for Enterprise Frontier Safeguards (EFS, in beta), this error is handled the same way as one saying that Anthropic can't check the bucket's setup:

1. Confirm the bucket is still the selected one under **Sealed Safety Data storage**.
2. Confirm the same under **Safety Case and Transcript storage**.
3. Save again.

If the second save produces the error again, he contacts his Anthropic account team.